**Q: Will any recent Go version do for `go install` of Anthropic's `ant` CLI? Also, what's the module path?**

No, installing from source requires Go 1.26.11 or later. The path includes a `v2` segment and ends in `cmd/ant`:

```bash
go install github.com/anthropics/anthropic-cli/v2/cmd/ant@latest
```

Go puts the resulting binary in `$(go env GOPATH)/bin`. Your shell needs that directory on its `PATH`, so add it if it's missing:

```bash
export PATH="$PATH:$(go env GOPATH)/bin"
```

If your Go toolchain is older than 1.26.11, upgrade it or use another install method. The script at `https://platform.claude.com/install/ant.sh` works on macOS, Linux and WSL, and `brew install anthropics/tap/ant` works on macOS.